In Go, a new major version of a module comes with a new import path, so moving a Go program to Claude API version `2026-10-21` involves editing imports. The root import `github.com/anthropics/anthropic-sdk-go` gains `/v2`, and `github.com/anthropics/anthropic-sdk-go/option` becomes `github.com/anthropics/anthropic-sdk-go/v2/option`. With every import rewritten, this command fetches the module:

```bash
go get github.com/anthropics/anthropic-sdk-go/v2
```

The target is Anthropic Go SDK 2.0.0, the earliest Go version on `2026-10-21`. On Amazon Bedrock that API version applies only to Claude 4.7 and later models.